A help desk technician, Callum, deploys the settings for his company's security sensor and asks a colleague to close her Claude Cowork task and begin another. No new sensor appears in the console, and he can't tell when the install is supposed to happen.

The timing follows the life of the virtual machine (VM) in which Claude Cowork runs commands and code on a user's computer. That VM starts the first time something needs it, usually when the user opens Cowork. It keeps running until Claude quits or the user signs out.

The endpoint detection and response (EDR) integration, in beta for Team and Enterprise plans, copies and checks the sensor package each time the VM starts and runs the install script at most once per start. Callum can have his colleague quit Claude Desktop, relaunch it, and open Cowork to get a fresh VM start.